Tool results determine what a replacement model can read in Resumable Messages, a Claude API beta (header `resumption-2026-10-08`). When Claude refuses and another model takes over the turn, text from the refused output is visible to the new model only if a tool result comes after it. Text with no tool result behind it stays unseen. The new model starts that text again following the `fallback` block, the content block that marks where it took over.